An `invalid_request_error` when measuring a request with a PDF can come from how the document is supplied. If your app normally gives Claude its reports through a `url` source or a `file` source, switch to base64 data for the measurement, because base64 is the form that can be counted. Beyond that, the file has to meet the same PDF requirements as in the Messages API. These are the terms of the Claude token counting endpoint, `messages/count_tokens`.